A tutoring app wants its replies to feel friendly and to pick up on how each student phrased a problem before explaining the solution. On Claude Sonnet 5, tone of that kind is requested in the prompt, since `temperature` cannot be set on this model and tone is guided through system-prompt instructions. For a warmer, more conversational product voice, the line to add reads: "Use a warm, collaborative tone. Acknowledge the user's framing before answering."